**Q: First week as the person running our Claude Console account. How do I get my coworkers in?**

You invite them to your Claude Console organization by email. Only organization Admins can do this, so you need the Admin role.

1. Log in as an Admin.
2. Open the Members page at platform.claude.com/settings/members.
3. Click "+ Invite" in the upper right corner of the page.
4. Type your coworkers' email addresses in the text box, up to 50 of them, separated by commas or new lines.
5. Choose the role for the new users from the drop-down.
6. Click "Send Invites."

Your coworkers then get an invite by email. These steps apply to the overall organization; working within a specific Console Workspace has its own separate instructions.